A founder selling security services has a list of dormant prospects and no good reason to contact any of them this week. She wants to know whether something has happened at one of those companies that would make a call timely. Draup for Sales, Draup's plugin in the Claude marketplace, surfaces what its listing calls signals: news and events about an account. The examples Draup gives are launches, partnerships, acquisitions, investments and leadership changes. She can ask about a prospect and get those events from Draup's proprietary data. An acquisition or a new leader at one of the companies could give her an opening, and spotting such "why-now triggers" is one of the typical uses named in the listing.